**A `404` when replacing an IP allowlist**

When a call to `POST /v1/organizations/ip_allowlist`, the Claude API's Replace IP Allowlist endpoint, returns `404`, two causes are tied to its beta status. The organization may not be enabled for the beta, or the request may be missing the beta header. Each request to this endpoint has to opt in to the IP Allowlist API beta by sending the header below.

```bash
-H 'anthropic-beta: admin-ip-allowlist-2026-10-22'
```